# Worked example: three sessions, three verdicts

Priya, an administrator of a self-hosted Claude Managed Agents server, has just unpaused an agent and must end its unfinished turns. Her list holds two of the agent's sessions that haven't ended and one session of an unpaused coordinator that uses the agent. To each she sends a `user.interrupt` event with nothing else in the request. A few seconds later she reads the session's status and lists its events with `order` set to `desc` (`Order` in C# and Go), so the newest event is on top.

**Session A** is `idle`, and no `session.thread_status_running` event is newer than her interrupt. It is done.

**Session B**, the coordinator's, shows a `session.thread_status_running` event above her interrupt. This is possible because an interrupt closes open tool calls but leaves the agent free to answer an earlier message and call tools. Priya interrupts again, waits, and rereads. On the second pass the session is `idle` with nothing running since the last interrupt, so she stops.

**Session C** is `idle`, and the `stop_reason.type` of its newest `session.status_idle` event is `budget_reached`. That also ends the loop, but it leaves a decision. If anyone raises or removes the budget, the session can continue its turn. Archiving the session blocks that and needs no new pause. It is also permanent, and the session can lose `/workspace`. Priya decides that this turn must not continue, so she copies the session's files first and archives it second.

With the last session handled, she starts the applications and workers that she had been holding back.